Something looks lopsided in a furniture maker's admin report. Its people tab lists both the designers who chat with Claude and the engineers who run API workloads, yet its conversations tab shows only the designers' browser chats and projects.

That result matches how the Compliance API divides its endpoints in a Claude Enterprise tenant. With a key that covers the parent organization, the directory endpoints (organizations, users, roles, and groups) return data from every linked organization, whether it is a claude.ai organization or a Claude Console organization. That explains the complete people tab.

The content endpoints (chats, files, projects, project attachments, and sessions) serve Claude Enterprise data only. Among them, the chat, file, and project endpoints return claude.ai chats, files, and projects. The developer should label the conversations tab as claude.ai content. Both endpoint groups require a Compliance Access Key carrying the relevant scope.